**Could Claude quietly edit the copy of our organization's server-managed settings that sits on a developer's machine?**

With Claude Code's file tools, an edit to that file has required a prompt since version 2.1.314. The October 30, 2026 release changed Claude's file tools to ask before they edit the local copy of your organization's server-managed settings. A user's own settings files already had this treatment, and the release extended it to the organization's locally stored copy. The change was described for the file tools. Running `claude --version` shows whether a developer's installation is 2.1.314 or later.